**Managing conversations from the keyboard**

Jae-won avoids the mouse when he can. He wants a key combination for beginning a fresh conversation with Claude in VS Code, and he has just closed a Claude tab by mistake and wants it back quickly.

The Claude Code VS Code extension has a setting for each shortcut, with opposite defaults. `claudeCode.enableReopenClosedSessionShortcut` is `true` by default, so Cmd/Ctrl+Shift+T already reopens the most recently closed Claude session tab. Jae-won presses it to recover the tab.

The shortcut for a new conversation is off until he enables it. `claudeCode.enableNewConversationShortcut` defaults to `false`; once he turns it on, Cmd/Ctrl+N starts a new conversation. He finds both options by searching VS Code's settings for their full names, and the reopen shortcut can be switched off there as well.